**Do I fill in `$POSTGRES_USER` myself?**

*Trying a backup test for self-hosted Claude Managed Agents on Docker Compose. `$POSTGRES_USER` and `$POSTGRES_DB` are empty in my shell. Should I hardcode them, and should I stop the stack first?*

Neither. The container sets both variables, so leave them as written, and keep the stack running. From its Compose directory, run the following, replacing only the backup and backup key paths:

```bash
docker compose exec -T postgres sh -c 'psql -U "$POSTGRES_USER" -d postgres \
    -c "DROP DATABASE IF EXISTS ${POSTGRES_DB}_restored" -c "CREATE DATABASE ${POSTGRES_DB}_restored"' \
  && age -d -i cma-backup.agekey cma_server-<old-version>.dump.age \
  | docker compose exec -T postgres sh -c 'pg_restore -U "$POSTGRES_USER" -d "${POSTGRES_DB}_restored" --no-owner --exit-on-error'
```

This creates a second database, decrypts the backup with `age` (1.4.0 or later), and loads it. Never start a server on that database.